# `permissions.denyInsteadOfPrompting` in Claude Code

`permissions.denyInsteadOfPrompting` is a Claude Code setting that was added in version 2.1.319 on November 6, 2026. It changes what happens to a tool call that would otherwise wait on a permission prompt: the call is denied, and the turn continues. The setting covers terminal sessions, subagents and teammates.